# How to compact a Ruby tool runner when the input grows past a threshold

This recipe uses the Anthropic Ruby SDK's beta tool runner with `claude-sonnet-5-6`. Compaction swaps the summarized messages for one `compaction` block, and the `compact-2026-09-04` beta lets you decide when that happens.

**Step 1. Pass the beta yourself.** The runner doesn't add it.

```ruby
runner = client.beta.messages.tool_runner(
  model: "claude-sonnet-5-6",
  max_tokens: 1024,
  betas: ["compact-2026-09-04"],
  messages: [{role: "user", content: "Find every page that mentions rate limits."}],
  tools: [search_docs]
)
```

Here `search_docs` is your own tool.

**Step 2. Check usage on each message.**

```ruby
runner.each_message do |message|
  runner.compact_before_next_turn if message.usage.input_tokens > 100_000
end
```

A guard against double compaction isn't needed. If `#compact_before_next_turn` is called while the block is handling the compaction response itself, the call does nothing.

**Step 3. Optionally steer the summary.** The method accepts the same config as the `compaction:` param of `messages.create`:

```ruby
runner.compact_before_next_turn({type: :summarize, instructions: "Keep the page URLs found so far."})
```

A second call made before the compaction has run replaces the pending one, so the later config is the one used.

**Step 4. Recognize the result.** The compaction response has `stop_reason: :compaction`, and `message.content.first.content` holds the summary. Its top-level `usage.input_tokens` and `usage.output_tokens` are both 0. To learn what the compaction cost, read `usage.iterations`.